**Q: Building a deep-research bot. Is there a rule of thumb for which Claude effort level to pick?**

No single rule holds for research tasks, so measure the model you ship. Two of Anthropic's results show the spread.

On DeepResearch Bench II, Claude Fable 5.2 gained 3.3 points going from `low` ($1.49 USD per task) to `high` ($4.82 USD), which is 3.2 times the cost. At `medium`, it was not measurably better than at `low`.

On DRACO, Claude Opus 5.5 dropped 13.3 points at `low` compared with `medium`.

Cutting effort cost Fable 5.2 a few points and cost Opus 5.5 far more. Since these are different models on different benchmarks, they show that the effect varies, but they don't explain why.